**I'm scripting a Claude Code plugin install and no settings dialog pops up. How do I give the plugin its API URL?**

When you install from the shell, `claude plugin install` doesn't prompt for the options a plugin declares under `userConfig` in its manifest. Supply them on the command line with `--config KEY=VALUE`, repeating the flag once for each option:

```shell
claude plugin install my-plugin@my-marketplace --config api_url=https://example.com
```

A plugin with three options takes three separate `--config` flags. To check your work, read the install output. If options remain unset, it can include a line saying they are `not yet set`. Once every option has a value, that line doesn't appear.